**`jwks_uri` and key discovery for workload authorization grants**

`jwks_uri` points to the keys that sign Claude Managed Agents workload authorization grants, the short-lived JWTs that identify an agent to your authorization server (beta, available by request). Reach it in this order:

1. Confirm that the grant's `iss` matches a customer issuer you stored, meaning the Anthropic URL that identifies the customer.
2. Read `/.well-known/openid-configuration` under that URL.
3. Check that its `issuer` equals the URL.
4. Fetch the keys at its `jwks_uri`.